**My Agent SDK app runs checks in `PreToolUse` and `PostToolUse` hooks around my own tools. Where do I register those hooks in Claude Managed Agents?**

For custom tools, move the logic into your event handler. In Claude Managed Agents (beta), a custom tool is one declared as `{"type": "custom", ...}` on the agent, and its function still runs in your process. Whenever the agent calls one, your client gets an `agent.custom_tool_use` event and answers with `user.custom_tool_result`. Since every such event passes through your client before you respond, that handler is the natural home for what the hooks did. Built-in tools differ because they run in the session sandbox. To review each of those calls, use `permission_policy: always_ask`.